A plugin tool policy delivered through the Claude apps gateway goes unenforced on any member machine running a Claude Desktop release earlier than 1.15200.0. Those releases disregard the setting because the gateway sends it as an array. Bring members' Claude Desktop installs up to date first, and only then count on the policy. The affected key, set for Claude Desktop in a gateway policy's `desktop` block, is `orgPluginSettings`.